**`notify_when_idle`: alone or attached to a message**

The `notify_when_idle` input of Claude Code's `SendMessage` tool, which requests one notice when another local session next goes idle or exits, behaves in two ways. Used on its own, it makes Claude Code subscribe without starting a turn or spending tokens in the watched session, and the notice is sent right away if that session is already idle. Attached to a message, it makes Claude Code deliver the message first and send the notice later. The input needs Claude Code v2.1.236 or later in both sessions.